# Design note: a lookup table for Claude model IDs

An application that uses several Claude models across platforms should store each model ID explicitly, keyed by model and platform. Building every ID from one template fails because the naming has cases that a single rule does not cover.

**Amazon Bedrock has a suffix exception.** Models of the Claude 4.6 generation and later generally take the form `anthropic.claude-{name}-{major}[-{minor}]`, as in `anthropic.claude-opus-4-8` or `anthropic.claude-sonnet-5`. Claude Opus 4.6 departs from it with `anthropic.claude-opus-4-6-v1`. No later Bedrock ID includes `-v1`, which was dropped starting with Claude Sonnet 4.6. A template would therefore get either Opus 4.6 or the models after it wrong.

```text
Claude Opus 4.6    anthropic.claude-opus-4-6-v1
Claude Sonnet 4.6  anthropic.claude-sonnet-4-6
Claude Opus 4.8    anthropic.claude-opus-4-8
```

These entries are base IDs. A request to the `bedrock-runtime` endpoint passes an inference profile ID, meaning the base ID behind a prefix such as `us.` or `global.`.

**Some platforms omit the date for older models.** Models before the 4.6 generation have a snapshot date in their Claude API ID, but Microsoft Foundry, Claude Platform on AWS and Amazon Bedrock (`bedrock-mantle`) list them by an undated ID. Copy those values from each platform's model table.

**Lifecycle is tracked per row.** Every Claude model ID has a deprecation and retirement schedule of its own, whether or not it contains a date. The table should hold lifecycle notes beside each ID, since one model's schedule does not tell you another's.